**`toolPolicy` and approval cards under Auto in the Claude tab**

`toolPolicy` let administrators keep an approval card for a connector tool by setting that tool to `ask`. This mattered after Claude Desktop v19.39161.1 (2026-12-17) changed Auto in the Claude tab on third-party (3P) deployments. From that release, Auto's safety check decided on most write tools of built-in connectors in place of an approval card, and the change included scheduled tasks. Microsoft 365 tools that send messages or change events were the exception and still asked.